`/doctor`, run inside a Claude Code session, performs a setup checkup. It examines installation health, invalid settings files, unused extensions, duplicate subagent names in the same directory, and checked-in `CLAUDE.md` content that Claude can derive from the codebase. Along with its findings it proposes fixes, and it asks before applying them.

```
/doctor
```